`id`, `name` and `description` are three string fields in the response of the Claude API's Get Compliance Role endpoint (`GET /v1/compliance/organizations/{org_uuid}/roles/{role_id}`). `id` is the role identifier in tagged ID form, for example `rbac_role_01SGBg3kEnZrdsVR2QmyJbvD`. `name` gives the role name, and `description` gives the role description. All three are typed as plain strings, unlike the response's two timestamp fields, which may be null.